Daniel wrote a small shell wrapper that tidies his workstation each Friday. It treats a zero exit status as proof that unused Claude Code plugin dependencies were deleted, yet last week they were still there after he answered no to a question on screen.

The behavior is by design. Without `--dry-run`, `claude plugin prune` removes orphaned dependencies (auto-installed plugins that nothing installed still needs) only after you confirm or pass `-y`/`--yes`. In an interactive terminal without `-y`, it lists them and asks `Remove? [y/N]`. The exit code is `0` whatever you answer, so it can't tell Daniel whether anything was removed.

To skip the question, he runs:

```bash
claude plugin prune -y
```

This removes them and prints `Removed N auto-installed plugins: <names>`.